A market-research agent reads dozens of long pages in one run. Each result stays in the conversation, so late turns on the Claude API haul along piles of text that the agent finished with long ago.

Bulky results accumulating across a long loop can be handled on the server with context editing or compaction, which clear or condense earlier context. A client-side prune, where the application removes old material itself at natural boundaries such as the end of a research phase, is also possible. It is gated on models that run the preserved-thinking check, because on those models a client-side edit of earlier turns invalidates later thinking.

Skip these levers when loops are short or the cleared content is still needed. Count in one further cost: every edit breaks the prompt cache from that point.